After tightening sign-in rules in another vendor's admin console, an engineer at a ticket-resale marketplace waited for the related item in his Claude security report to update. It kept saying that nobody had vouched for it, and he suspected a sync delay.

No sync is coming if the item is a manual control in Security posture, the claude.ai page that compares an organization's settings with Anthropic's recommendations. A person decides the result of a manual control, because Anthropic cannot read the setting, for example when it lives in another vendor's console. The control `oauth_conditional_access` is one of this kind.

Someone who is allowed to attest must record the organization's standing on the Security posture page. That record is an attestation. While none is in effect, the manual control's result is Not attested (`not_attested`).